The Tripadvisor plugin in the Claude marketplace has tools that operate on specific Tripadvisor IDs, which identify either a location or a hotel. Its listing gives guidance for later turns in a conversation: follow-up requests should re-use these identifiers to refine results accurately. A second question about the same hotel, for example, should carry the same hotel ID.